**The analyzer subagent**

The analyzer is the only subagent in the `/claude-api hillclimb` loop, which iteratively improves a Claude-powered app against a fixed eval. The main session can spawn it when useful, including while an eval is running in the background. Other work is not delegated to subagents. Quick steps such as applying the round's change and writing the record in `vN/change.*` happen in the main session, and the eval runner is launched as a plain command.